**Q: Voice clips in Slack: can Claude do anything with them?**

Yes, with one condition. The Claude Code 2.1.300 release, dated October 14, 2026, added Slack voice clip support to Claude in Slack as a Claude Tag feature. Claude reads Slack's own transcript of a clip when Slack has one. The support therefore depends on Slack having produced a transcript for that clip. If a colleague records a voice clip describing a bug and Slack has transcribed it, Claude works from that transcript text. For a clip that Slack has no transcript of, typing out the request gives Claude text to read.